The fast decision tree that closes the Zoom plugin's Team Chat preflight runbook (anthropics/knowledge-work-plugins) has two branches for 404 errors. When the bot token request returns 404, the developer checks the token URL (`/oauth/token`) first and the proxy path next. When all channel APIs return 404, the cause is a route mismatch between an old UI and new backend routes.